Context engineering, as Anthropic's April 8, 2026 article on Carta Healthcare describes it, is getting right what to include, what to exclude and in what sequence when giving information to a model. The article says an AI agent's performance is determined by what the model is given to work with and not solely by the model, and that the best prompt underperforms if fed incomplete, unordered or poorly scoped information. In Lighthouse, Carta Healthcare's clinical data abstraction platform, every extracted data point needs different source documents, a different time window and a different amount of context.